**A memory change in our store lists a `session_actor` as the author. I expected it to show the API key that started the session. How do I trace who's behind it?**

The version does not hold that key. In Claude API memory stores (beta), a `session_actor` in a memory version's `created_by` is an agent that wrote through the store's mounted filesystem at `/mnt/memory/`. It names the session, and the API key that created the session is not recorded on the version.

Read `created_by` as the party that made the change, which is not the same as the party ultimately responsible for it. To learn more about where the change came from, take the actor's `session_id` (a `sesn_...` value) and retrieve that session.